**Decision guide: routing an incoming cease-and-desist letter after triage**

The ip-legal plugin in Anthropic's claude-for-legal repository includes the `/ip-legal:cease-desist` skill. Its receive mode (`--receive`) triages a cease-and-desist (C&D) letter that someone sent you and produces an options memo with a recommendation. The final step, Step 7, "Hand off", routes the matter according to two inputs: the memo's recommendation and the user's confirmation. Find the confirmed outcome below to see what the skill tells Claude to do.

**Is the outcome to respond firmly?** Claude is to hand off to send mode, with the context pre-populated as a response letter:

```
/ip-legal:cease-desist --send
```

That hand-off triggers the send-mode gate anew. The gate is the checkpoint that runs before a final draft is written to disk.

**Is the outcome to negotiate?** The instruction is to start a holding letter or negotiation track in the matter.

**Is the outcome to pre-empt, or to file to cancel?** Pre-empting refers to a declaratory judgment (DJ) action, and filing to cancel refers to a step such as a TTAB cancellation. Here the skill says "do not draft." Claude is to escalate to outside counsel as set out in the IP litigation row of the practice profile, the configuration file written by the plugin's cold-start interview.

**Is the outcome to comply, or to ignore the letter?** Both paths end with the same three actions. Claude is to log the decision in the matter history, issue or confirm the legal hold, and close the triage record.